Attestations that predate your access to the Compliance API can still be traced to a person through current Security posture results. A key with `read:org_audit` can do it, as can a key that combines `read:compliance_user_data` with `read:compliance_org_data`. What such a key reads is the user ID of whoever recorded the statement about the control on the claude.ai Security posture page. The results endpoint carries that ID in `attested_by`, in the cases where it returns the field.